**Q: I assumed Anthropic had its own special procedure for updating the Claude iOS app by hand. Do I have to learn something different from how I update my other apps?**

No. The manual update steps for Claude for iOS are Apple's own App Store instructions. You open the App Store, tap the "My Account" button or your photo at the top of the screen, scroll down to the pending updates, and tap "Update" beside Claude for iOS to get the newest version.

The situation differs for Claude for Intune, the managed version of Claude for iOS for Enterprise plans. When an organization has installed it through Intune, its IT team decides when the app updates.